**How to set a first spend cap on a Claude apps gateway**

These steps give every developer who uses a Claude apps gateway a default ceiling of $500 per month.

1. Add the `admin:` block to `gateway.yaml` and restart the gateway. After the restart, it serves the spend limits admin API at `/v1/organizations/spend_limits`.

2. Pick a credential that can write. A key listed in `admin.write_keys` has full access, while a key in `admin.read_keys` can only make `GET` requests and so cannot create a cap. Either kind goes in the `x-api-key` header. The audit log records the key's `id` as `admin-key:<id>`, so give Terraform, CI, and every other automation a separate key.

3. Convert the dollar figure to cents. The `amount` field is a whole-number string of USD cents, which makes $500 the string `"50000"`.

4. Send a `POST` with `scope`, `amount`, and `period`:

```bash
curl -sS https://claude-gateway.internal.example.com/v1/organizations/spend_limits \
  -H "x-api-key: $GATEWAY_ADMIN_WRITE_KEY" \
  -H "Content-Type: application/json" \
  -d '{"scope": {"type": "organization"}, "amount": "50000", "period": "monthly"}'
```

The same `POST` handles later changes, because it both creates and updates caps. To add a tighter $100-per-day cap for each member of the `contractors` group, send this body:

```json
{"scope": {"type": "rbac_group", "rbac_group_id": "contractors"}, "amount": "10000", "period": "daily"}
```

Two special values of `amount` have opposite effects. `null` makes the cap unlimited, whereas `"0"` is a zero cap that blocks every request.